**My mod's settings aren't applying in Claude Code. What's the difference between `settings.read hook skipped` and `settings.read bypassed by cc-plugin-sec-default` in the debug log?**

They point to different causes. When `settings.read hook skipped` follows your mod's name in the Claude Code debug log, your hook failed, and you need to fix the error that the line reports. When `settings.read bypassed by cc-plugin-sec-default` appears on a line that names your mod ahead of it, the built-in guard skipped your hook. The step for that case is to ask your organization's administrator to install the mod as one of the organization's mods. To capture these lines in a file you can search, start the session like this:

```bash
claude --debug-file ./mod-debug.log --plugin-dir ./first-mod
```